Fallback credit exists for developers who code their own retry on another model after a Claude API refusal, a request declined by a safety classifier. Its benefit is avoiding payment for a second cache write, and the developer has to redeem it to get that benefit. One exception applies: with Resumable Messages turned on, a token for resuming on another model replaces the fallback credit token.